**`sessionRetentionHold` in a catch-all or organization-wide policy**

`sessionRetentionHold`, the deprecated hold key that Claude Desktop on third-party (3P) stopped reading on December 17, 2026, reaches further when it sits in a Claude apps gateway's catch-all policy (`match: {}`) or in the Enterprise Admin Console's organization-wide settings. There it also covers the users of every other policy that leaves the key out. To replace it, set `chatSessionRetentionDays`, `taskSessionRetentionDays`, and `codeSessionRetentionDays` to `3650` where the hold is and in every policy that sets any of the three. On the gateway, and for devices before version 19.28495.0, the task key is `coworkSessionRetentionDays`. No policy needs to be added or reordered.